**How a Claude Code plugin slash command is laid out on disk**

To define a slash command the way Anthropic's plugin-dev examples do, an author writes a prompt in Markdown and puts YAML settings above it, fenced by `---` lines. Those settings, called frontmatter, draw on fields like `description`, `argument-hint`, `allowed-tools` and `model`, and the examples do not all set every one.

```markdown
---
description: Analyze code quality using plugin tools
argument-hint: [file-path]
allowed-tools: Bash(node:*), Read
---

Analyze @$1 using plugin's quality checker:
```

These opening lines come from `commands/analyze.md`. Like the other command-development skill examples in claude-plugins-official, the file is saved in the plugin's `commands/` directory.